# Decision Guide: Is This Task a Good Candidate for AI?

The 2026 State of AI Agents Report draws on Anthropic's 2025 Economic Index, an analysis of over 3.5 million anonymized Claude conversations, to describe where enterprise AI takes hold. Its findings can be put as four questions.

**1. Does the task fit the conditions under which deployment succeeds?** According to the report, success comes where model capabilities are strong, deployment barriers are low and employee adoption is quick.

**2. Does it have a trait linked to minimal adoption?** The report names three: a requirement for regulatory approval, dependence on dispersed tacit knowledge, and a need for capabilities that AI can't handle.

**3. Is it being ruled out on token cost?** The Index found that the most expensive tasks had the highest usage rates, as businesses deployed where models were capable and automation created real economic value. For technical decision makers, the report says, this suggests that return-on-investment (ROI) calculations should center on business outcomes and not on token costs. It cites complex code generation, multi-step research synthesis and detailed document analysis as work that takes more compute yet delivers outsized returns when done well.

**4. Can the needed context be supplied?** The report calls context the real bottleneck. Companies whose data is fragmented or siloed will struggle to unlock sophisticated use cases, it warns. For some organizations, costly data modernization and investments to surface contextual information may be the primary bottleneck for AI adoption.